A football club's C# tool drafts matchday social posts, and its config file holds three tuning numbers for how adventurous the wording should be. The tool calls Claude through the `IChatClient` interface and copies the numbers into `ChatOptions`. After upgrading the `Anthropic` package to 13.0.0, the developer wonders whether those numbers still matter.

They do not. In the Anthropic C# SDK v13, which uses API version `2026-10-21`, the `IChatClient` adapters created with `AsIChatClient()` ignore three sampling options: `ChatOptions.Temperature`, `ChatOptions.TopK`, and `ChatOptions.TopP`. Whatever values the config file supplies for them have no effect on calls made through the adapter. The developer can delete the three assignments and their config entries, so that nobody on the media team edits a setting that the adapter disregards.